# Questions After Creating a First Managed Agents Deployment

These answers apply to a deployment in Claude Managed Agents, the resource that launches agent sessions on a schedule.

**Can it run before its first scheduled time?**
Yes. `POST /v1/deployments/{id}/run` triggers it by hand, and that run counts as the smoke test.

**Where does the output go?**
Fetch the most recent `deployment_runs` entry and take its `session_id`. In the Python SDK, `files.list(scope_id=session_id)` lists the artifacts.

**Is there a way to watch the run?**
Console shows a session live at this address, with `default` changed to the workspace slug:

```
https://platform.claude.com/workspaces/default/agents/sessions/{session.id}
```

**`client.beta.deployment_runs` is missing from the SDK. Why?**
Deployments are a more recent part of Managed Agents, and an installed SDK or CLI may predate them. Test with `hasattr(client.beta, "deployments")` in Python or `ant beta:deployments --help` in a shell. If `client.beta.deployments`, `client.beta.deployment_runs` or `ant beta:deployments` is absent, use raw HTTP against `POST /v1/deployments` and include the `managed-agents-2026-04-01` beta header.

**What happens when a tool call needs permission overnight?**
A tool-use event whose `evaluated_permission` is `ask` pauses until it receives a `user.tool_confirmation`. No client is streaming a scheduled session, so without extra code the call waits indefinitely. Build a webhook handler for `session.status_idled` and register its URL in Console. The handler lists the session's events and answers every paused call.

**Should the handler approve or deny?**
It denies, unless the user has supplied a rule that says otherwise.

**Is the webhook enough by itself?**
Not when async tools are enabled, because the webhook might never arrive. Add a timer that lists the events of sessions in the `running` state, and make sure each call is answered only once.